# Glossary: terms for self-hosted Managed Agents workers

These entries cover `self_hosted` environments in Claude Managed Agents, a beta feature (header `managed-agents-2026-04-01`) on the Claude API and Claude Platform on AWS. The three SDK helpers below exist in the Python, TypeScript and Go SDKs and differ in how much control they leave to you.

**`EnvironmentWorker`.** The helper that suits most cases. It polls for work, sets up each session and runs the tools end to end, and it looks after the `AgentToolContext` and the toolset without your involvement.

**`handle_item()`** (TypeScript `handleItem()`, Go `HandleItem()`). An `EnvironmentWorker` method that serves a single work item claimed earlier by a poller, either `ant beta:worker poll --on-work` or your own code. It returns when the worker finishes with that item's session.

**Memory store directory.** The local copy of an attached memory store, one per store, at `/mnt/memory/<store>/`. The worker creates it on claiming a session and removes it on finishing with the session or on a graceful stop. The memories themselves stay in the store.

**`mount_path`** (Java and PHP `mountPath`, C# and Go `MountPath`). The field of the session's memory store resource that holds the directory's full path, for example `/mnt/memory/user-preferences/`.

**`run()`** (Go `Run()`). The `EnvironmentWorker` method that keeps running indefinitely and picks up sessions as they arrive.

**Session tool runner.** `client.beta.sessions.events.tool_runner()` (TypeScript `client.beta.sessions.events.toolRunner()`, Go `client.Beta.Sessions.Events.NewToolRunner()`). Given a session ID and a tool list, it executes one session's tool calls. It fits work that is already claimed.

**Work poller.** `work.poller()` (TypeScript `new WorkPoller()`, Go `environments.NewWorkPoller()`). It polls the work queue and hands over each claimed session, so that your code decides what happens next, such as launching a sandbox instead of running tools in process.